Update Compliance Settings (`POST /v1/organizations/compliance_settings`), a beta endpoint of the Claude API, lists two specific error codes: `compliance_api_in_use`, with HTTP status 400, and `sandbox_egress_restricted`, with HTTP status 403. Each code appears as the value of `error.details.error_code` in the response body. Like any method of the API, the endpoint can also return the general HTTP errors.